A meaningful error shown to the user or developer is what an MCP (Model Context Protocol) client SHOULD produce when its registration request is rejected. One cause that clients MUST be ready for is a redirect URI that violates the constraints of an authorization server implementing OpenID Connect (OIDC). These two rules appear in MCP revision `2026-07-28` and govern Dynamic Client Registration, the mechanism that same revision deprecates while keeping it for backwards compatibility.